# How to add tests to existing code with Claude Code

Writing and executing tests is part of the Build stage of the development lifecycle, where the Claude Code coding agent also helps implement code and create commits and pull requests. The Deploy stage comes next and covers automating CI/CD, configuring environments, and managing deployments. Use this procedure when a source file lacks coverage, or when you need more edge-case tests that follow your project's conventions.

1. **Pick the source file and a reference directory.** The reference directory holds existing tests whose style the new ones should follow.
2. **Write one prompt that names both, plus the cases to cover.**

```
> add tests for @src/billing/invoice.ts — cover the edge cases around partial refunds. match the style of the existing tests in tests/billing/
```

3. **Let Claude Code generate and run the tests.** It reads `src/billing/invoice.ts` and the `tests/billing/` directory, creates a new test file in the existing style, and runs that file to confirm the tests pass.
4. **Answer any question about gaps.** If obvious coverage gaps remain, Claude Code flags them and asks whether you want them addressed.

## If the tests already exist and are failing

A failing suite calls for a different prompt, one that names only the test file:

```
> the tests in tests/auth.test.ts are failing, can you figure out why and fix them
```

You can send this without knowing which source file is at fault. Claude Code starts from the test file, traces through the modules under test to the mismatch, and proposes an edit. After your approval, it re-runs the suite to verify the result.